# Self-check: what will this Claude Code hook matcher do?

Each item names a Claude Code hook event and a `matcher`, the field that filters when the hook fires.

**1. `CwdChanged` with matcher `src`.**
The hook fires on every occurrence. `CwdChanged` has no matcher support, and Claude Code ignores the field without warning. The other events that always fire are `UserPromptSubmit`, `PostToolBatch`, `Stop`, `TeammateIdle`, `TaskCreated`, `TaskCompleted`, `WorktreeCreate`, `WorktreeRemove`, and `MessageDisplay`.

**2. `ConfigChange` with `policy_settings`.**
This is valid, since the event filters on configuration source. The remaining sources are `user_settings`, `project_settings`, `local_settings`, and `skills`.

**3. `InstructionsLoaded` with `slash_command`.**
That value belongs to `DirectoryAdded`, which filters on how a directory was added (`slash_command` or `register_repo_root`). `InstructionsLoaded` filters on load reason: `session_start`, `nested_traversal`, `path_glob_match`, `include`, or `compact`.

**4. `PreSkillShellCommand` with a skill's name.**
This uses the wrong kind of value. The event matches the tool that runs the command, `Bash` or `PowerShell`. Skill and command names go with `UserPromptExpansion`.

**5. `ElicitationResult` with a configured MCP server's name.**
This is correct, and `Elicitation` takes the same values.

**6. `FileChanged` with `.envrc|.env`.**
The matcher supplies literal filenames to watch, and the event doesn't follow the usual matcher rules when building its watch list. `FileChanged` also shares a stricter exact-match set with `StopFailure`: letters, digits, `_`, and `|` only. On those two events, `|` is the sole separator for alternatives, and a comma, space, or hyphen leaves the matcher evaluated as a regular expression.